Seeing when each epic runs, and rescheduling it by hand, is handled with horizontal bars on a timeline in the JIRA-like Canopy app. Each bar stretches from the epic's start to its due date, moves when dragged to shift the dates, and grows or shrinks at its ends to alter the duration. Four zoom levels are offered: day, week, month and quarter. Dependency lines between epics are left as a future feature. This is the roadmap view described in the Canopy build plan, a file in Anthropic's archived GitHub repository anthropics/riv2025-long-horizon-coding-agent-demo.